**Spotting the default workspace and untiered usage**

Code that recognizes the default workspace by a missing ID will stop finding it once a Claude Console organization leaves the legacy Usage and Cost API, because the beta Usage and Cost Analytics API reports that workspace's actual `workspace_id` (Claude Enterprise organizations get `null` in that field). Meanwhile, usage lacking a tier or a geo loses its placeholder strings: `service_tier` and `inference_geo` are `null` instead of `"standard"` and `"not_available"`. To fetch the rows that have no geo, the filter remains `inference_geos[]=not_available`.